**Our staff live in Teams and our customers message us on WhatsApp. I take it a Claude agent needs a separate handler per platform?**

Not if you begin with the Chat SDK quickstart for Claude Managed Agents (beta). It is in `managed-agents/chat-sdk` of the `anthropics/claude-quickstarts` repository and is built with Vercel's Chat SDK. As shipped, the app is a research analyst in a browser chat, so it does not start out on Teams or WhatsApp. The part you change is the Chat SDK adapter: swapping it moves the same handler to Slack, Teams, Discord or WhatsApp, which covers both of your channels. Behind the chat, each conversation is one persistent session, a running agent instance that holds the transcript and runs tools in a sandbox on the server side.